A developer who runs Claude Code on a personal consumer plan is not covered by legacy zero data retention (Legacy ZDR), the arrangement under which Anthropic does not store prompts or responses at rest after an API response, except where needed to comply with law or combat misuse. The result is identical in Claude's web, desktop, and mobile apps. What decides it is the plan: Legacy ZDR excludes Claude consumer products, which are the Free, Pro, Max, and Ultra plans.